For an event-ticketing bot, a developer drafted a pre-flight check that inspects the final piece of each request and turns reuse off whenever that piece might not be storable, for fear of an error.

Automatic caching on the Claude Messages API already handles this. The feature is a top-level `cache_control` field that normally places the cache breakpoint, the end of the stored prompt prefix, at the last block. If that block isn't eligible as an automatic breakpoint target, the system silently walks backward to the nearest eligible block and uses it. If it finds none, caching is skipped.

The check can go, but the fallback happens without notice, so the breakpoint may sit earlier than expected or nothing may be cached. In the Python SDK, `response.usage.model_dump_json()` gives the response's usage. Automatic caching isn't available on Amazon Bedrock (`bedrock-runtime`).